**Claude Opus 4.5 gets the interleaved thinking beta on Microsoft Foundry, so it's covered on the Azure-hosted option too, right?**

No, that beta listing belongs to the other hosting option. Interleaved thinking (reasoning between tool calls) is in beta through the Messages API for Claude Opus 4.5 on Microsoft Foundry (hosted on Anthropic). On Microsoft Foundry (hosted on Azure), Claude Opus 4.5 is not listed, and the only model with the beta is Claude Haiku 4.5.

Claude Haiku 4.5 interleaves only with the deprecated extended thinking and the `interleaved-thinking-2025-05-14` header. If you want an Opus model on the Azure-hosted option, Claude Opus 5.5, Claude Opus 5 and Claude Opus 4.8 have interleaved thinking available there without a beta.